**Anatomy of an `mcp_oauth` credential in Claude Managed Agents**

An OAuth credential for an MCP server is stored in a vault, the Claude Managed Agents (beta) object that holds MCP server credentials. In the Anthropic PHP SDK the credential is described by an `auth` array with two layers.

The outer layer identifies the server and the current token. `type` is `'mcp_oauth'`; `mcp_server_url` is the server's address, such as `https://mcp.slack.com/mcp`; `access_token` is the token itself; and `expires_at` is a timestamp written like `2026-04-15T00:00:00Z`. A fifth key, `refresh`, opens the inner layer.

Inside `refresh` are five entries: `token_endpoint` (for Slack, `https://slack.com/api/oauth.v2.access`), `client_id`, `scope`, `refresh_token` and `token_endpoint_auth`. The last is itself a small array, for example `['type' => 'client_secret_post', 'client_secret' => '...']`.

The whole array is handed to `$client->beta->vaults->credentials->create(vaultID: $vault->id, displayName: "Alice's Slack", auth: [...])`. Two spellings meet in that call. PHP named arguments such as `vaultID` and `displayName` are camelCase, and every key within `auth` is snake_case.

Rotation, for example after a token refresh, uses a much smaller array. The `update` method takes the credential ID as its first, positional argument, and `auth` carries only the type and the new token values:

```php
$client->beta->vaults->credentials->update(
    $credential->id,
    vaultID: $vault->id,
    auth: [
        'type' => 'mcp_oauth',
        'access_token' => 'xoxp-new-...',
        'expires_at' => '2026-05-15T00:00:00Z',
        'refresh' => ['refresh_token' => 'xoxe-1-new-...'],
    ],
);
```

`mcp_server_url`, `token_endpoint`, `client_id`, `scope` and `token_endpoint_auth` are not repeated here.